Role changes and new grant values are handled differently in a Keycloak realm for a self-hosted Claude Managed Agents deployment. After a change to roles, repeat the role removal test, which takes one role at a time off the test agent's user and expects `did not accept` in the session's deployment log. A new `sub` makes grants fail until the users' identity provider links are updated, and a new `platform` does the same until the client profile is updated. Have the operator report either one before an upgrade.